Jamal leads a small marketing team and has just heard that Claude can be connected to Windmill, his company's performance review platform. He is curious whether doing so would let him edit employee records or invite new people, things normally handled by the People Ops administrator.

The answer depends on his Windmill account. The Windmill HR listing in the Claude marketplace states: "All access respects your Windmill role and permissions." The connector offers features such as updating employees, inviting workspace members and querying feedback, but each user reaches them only within the role and permissions they hold in Windmill. Jamal can do through Claude what his role allows, and the administrator can do what hers allows.